Shared memory in Asana's AI teammates, the company's AI agents, has one role-based restriction. Anyone can give an agent feedback on a task. Only admins and editors, however, can commit feedback to permanent memory, undo it, or delete from that memory. Feedback from everyone else applies only to the current task.